Sometimes a Claude data export download produces just one small file instead of the expected data. If that file is named manifest.json, the links to the actual data are inside it. The correct procedure is sequential: while signed in to the account that requested the export, follow a single link, wait for its file to finish, and only then open another.